**Keep-alive requests when every turn is paused (Claude Sonnet 5.5)**

Keep-alive requests, the extra Claude API calls that refresh a 5-minute prompt cache, cost more than the 1-hour cache setting on Claude Sonnet 5.5 when a pause of 6 minutes or more came before every turn. Anthropic re-billed each keep-alive session's own tokens at 1-hour cache prices on its 20-issue triage job. Keep-alive came out 7% more expensive at 6 minutes, 9% to 10% more at 20 minutes, and 66% to 73% more at 45 minutes. The 6-minute figure excludes one run with timeouts.